**`redacted_thinking` belongs in the returned message too**

`redacted_thinking` is a Claude API block type that must accompany `thinking` blocks when code returns a tool result. Both types go back in the order in which they arrived. Retaining `thinking` while discarding `redacted_thinking` leaves the assistant turn incomplete, which can return a 400 error. Tampering within a run of thinking blocks is rejected as well: editing blocks, reordering them, or dropping some of them returns a 400 error.